The owner of a busy customer-support bot suspects that her code alters earlier turns somewhere, but she won't risk changing live answers to find out. Her model has preserved thinking, the Claude API check of each `thinking` block against the history that produced it, and the check is not enforced by default there.

A record-only pass suits her. Send the beta header alone and leave the `drop_block`/`error` field unset. Requests with edited history then return `thinking_mismatch_allowed` entries while the model receives the same input as before. Logging them in production locates the edits, and is worth doing before a `drop_block` replay. The entries are a lower bound on what `drop_block` would remove.

This doesn't work on the 5.6 models, Claude Fable 5.2, Claude Mythos 5.2, or Claude Mythos 5.1 on the Claude API, Vertex and Foundry, where the header alone still gets a 400.